**If I swap the model with an override when starting a session, does that bump my agent's version?**

It doesn't. In Claude Managed Agents (beta), an agent is a persisted, versioned configuration, and a session is one stateful interaction that references it. Overrides sent in the `agent_with_overrides` form at session creation are session-local. The agent resource stays as it was, and no new agent version is created. With the Python SDK:

```python
session = client.beta.sessions.create(
    agent={
        "type": "agent_with_overrides",
        "id": agent.id,
        "model": "claude-opus-5-6",
    },
    environment_id=environment_id,
)
```

That one session runs on `claude-opus-5-6`. A later session that references the same agent without overrides uses the agent's stored model, so this form suits trying a different model or granting an extra tool for a single run.